Responsive design, tap targets, font sizes and viewport configuration are the four things examined to judge whether a site is mobile-friendly, while oversized images, scripts that block rendering and too many redirects are the likely culprits listed for pages that load slowly. Both checks, mobile-friendliness and page speed, belong to the technical checklist of the `/seo-audit` skill in Anthropic's marketing plugin (GitHub repository anthropics/knowledge-work-plugins).